A grant writer at a conservation nonprofit opens Claude in the morning with a loose question about a funding proposal. He can't yet tell whether it will stay a quick discussion or grow into a bigger job, and he dislikes having to pick between chat and Cowork before he has typed anything.

Unified Claude removes that decision. Anthropic released it in public beta on October 8, 2026 for Team and Enterprise organizations, and it brings chat and Cowork together as one place to work. Members no longer choose between the two before they start.

The choice is unnecessary because every conversation in unified Claude begins as a chat. If the task turns out to need code run or files worked on, Claude carries on in the same conversation. The grant writer gets this only after an Owner or Primary Owner at his nonprofit turns the beta on.